**Listing and removing organization users in Go**

Taking a user out of an organization is DELETE /v1/organizations/users/{user_id}, and the reply is an `*anthropic.OrganizationUserRemoveResponse`. The Anthropic Go SDK names this method `Remove`, so the full call is `client.Organization.Users.Remove`. Seeing who the users are is GET /v1/organizations/users, which delivers a `*pagination.Page[anthropic.OrganizationUser]` through `client.Organization.Users.List` and its `anthropic.OrganizationUserListParams` query.

```go
// query is an anthropic.OrganizationUserListParams
page, err := client.Organization.Users.List(ctx, query)

removed, err := client.Organization.Users.Remove(ctx, userID)
```